The Messages API advisor tool and the Claude Managed Agents (beta) advisor follow the same per-model delivery policy. An advisor is a model consulted mid-turn for strategic guidance. A model that returns plaintext results through the Messages tool, such as `claude-opus-4-8`, gives a session's client readable text content. One that returns redacted results there, such as `claude-opus-5-6`, gives the client a `[{"type": "redacted"}]` block. The advisor's thinking stays hidden under both policies. `claude-opus-4-8` is a valid advisor only for agents on `claude-opus-4-8` or below.